**`subject` on a `federated_actor` in Get Cost By Dimension**

`subject` is the provider's identifier for the caller on a `federated_actor`, the federated identity type in the Claude API's beta endpoint `GET /v1/organizations/analytics/cost`. It is a string or null. On `aws` it holds the IAM principal ARN, so one role counts as one actor across its sessions. On `gcp` it holds the caller's IAM principal identifier as Google Cloud reports it, such as `serviceAccount:<email>`, `user:<email>` or a `principal://...` URI.